A freelance consultant is reviewing a client's plan for a Zoom app. The plan leans on advice from a Claude plugin about Zoom's Rivet library, and he wants to know which code repositories that advice can be compared against, apart from the written documentation.

The Zoom plugin for Claude, a partner-built plugin in Anthropic's knowledge-work-plugins repository, records this in the source map of its rivet-sdk skill. That file, at `partner-built/zoom-plugin/skills/rivet-sdk/references/source-map.md`, has a heading "External Validation Repos" with four entries:

- `zoom/rivet-javascript-sample`
- `zoom/isv-rivet-starter`
- `zoom/Rivet-Server-Sample`
- `zoom/rivet-javascript`

The map keeps these four repositories separate from its other list, the locally crawled docs, so the consultant can tell which references are external repositories and which are crawled documentation. He notes the capital letters in `zoom/Rivet-Server-Sample`, the only one of the four names written that way.